`docker compose down` with the `--remove-orphans` flag takes down the development Compose stack of self-hosted Claude Managed Agents. Run it in the terminal you keep for `docker compose` commands:

```bash
docker compose down --remove-orphans
```

What it removes is the stack's containers. What it leaves in place is the database, along with the volumes that hold your sessions' files. Erasing those is a separate, deliberate step with different commands.